Copy and paste left a kitchen remodeler's materials assistant with two Claude API calls, one for the first question and one for sending lookup results. Over a month of edits their settings drifted apart, and the developer now wants one place to define them.

Anthropic's thinking-with-tools tutorial routes every request in its Python loop through a single `send()` function. Each call carries the same system prompt, tool list and thinking settings, and only `messages` grows. `get_record` is the lookup tool's definition, and the tutorial's printing code is left out here:

```python
SYSTEM = (
    "After each tool result, reflect on what it shows and "
    "plan your next step before you act."
)


def send() -> Message:
    response = client.messages.create(
        model="claude-opus-5-6",
        max_tokens=16000,
        thinking={"type": "adaptive", "display": "summarized"},
        system=SYSTEM,
        tools=[get_record],
        messages=messages,
    )
    return response
```

The system prompt asks Claude to consider each tool result and plan ahead of acting, and it accompanies every request.